A user on a Claude Team or Enterprise plan may write "use a casual tone" in their individual instructions and still get formal replies. That happens when an owner has saved something like "Always respond in formal English" for everyone, because Claude favors organization instructions in a direct conflict. The ordering comes from prompt-level instructions, which means rare contradictory cases may turn out differently, and testing is the way to check that Claude behaves as expected.